# Worked example: from token response to an authenticated MCP call

This example follows an MCP client over HTTP, under protocol version 2026-07-28, after it has traded an OAuth authorization code at the authorization server's token endpoint. The reply is JSON:

```json
{
  "access_token": "eyJhbGciOiJSUzI1NiIs...",
  "token_type": "Bearer",
  "expires_in": 3600,
  "scope": "mcp:tools"
}
```

The client copies `access_token` into the `Authorization` header. It does so on every HTTP request to the MCP server, and it never places the token in the URL. A call to list tools looks like this:

```http
POST /mcp HTTP/1.1
Host: your-server.com
Authorization: Bearer eyJhbGciOiJSUzI1NiIs...
Content-Type: application/json
Accept: application/json, text/event-stream
MCP-Protocol-Version: 2026-07-28
Mcp-Method: tools/list

{
  "jsonrpc": "2.0",
  "id": 1,
  "method": "tools/list",
  "params": {
    "_meta": {
      "io.modelcontextprotocol/protocolVersion": "2026-07-28",
      "io.modelcontextprotocol/clientInfo": {
        "name": "ExampleClient",
        "version": "1.0.0"
      },
      "io.modelcontextprotocol/clientCapabilities": {}
    }
  }
}
```

Validation comes before any processing. The MCP server checks the token and confirms that it was issued for this server. Three outcomes follow.

1. The token passes and carries the needed scope, so the server answers the request.
2. The token is invalid or has expired, and the server returns `401`.
3. The token is valid but a scope is missing. The server should then answer with `403 Forbidden` and an `insufficient_scope` challenge:

```http
HTTP/1.1 403 Forbidden
WWW-Authenticate: Bearer error="insufficient_scope",
                         scope="mcp:tools",
                         resource_metadata="https://your-server.com/.well-known/oauth-protected-resource/mcp"
```

In the third case the client should begin a step-up authorization flow, in which it asks again for a wider set of scopes: those in the challenge plus those it requested earlier. It should also cap the number of retries.